"Same everywhere" or "different everywhere"? Writing a runbook for a farm cooperative's grain-pricing MCP server, an engineer looks for one rule that covers all credentials. Traders reach the server from claude.ai through an MCP tunnel in Claude Enterprise, which will soon run on two clusters, each with its own install of the tunnel stack.

No single rule fits, because the best practices for several installs point in opposite directions for the two credentials:

- **Connect tokens are unique.** Every install gets its own, so that revoking one keeps the others connected.
- **Your own certificate authority (CA) is shared between clusters.** A tunnel holds at most two CAs, and each install with a setup token adds one, so sharing keeps room for a CA replacement.

For the cooperative's two clusters, the runbook lists two connect tokens and one CA of its own.